A wedding planner's script can add one vendor meeting to a calendar: it asks the model, runs the requested action, sends the outcome back and prints the reply. Now it should handle longer errands, and its author wants to know how much has to change.

Two things change when single-turn tool use on the Claude API becomes an agentic loop, meaning a cycle that keeps running tools and returning their results. First, the one fixed follow-up becomes a `while` loop, which continues as long as the response's `stop_reason` is `"tool_use"`. Second, `messages` is no longer rebuilt for each request. It is one list that grows. In Python:

```python
while response.stop_reason == "tool_use":
    tool_use = next(b for b in response.content if b.type == "tool_use")
    result = run_tool(tool_use.name, tool_use.input)
    messages.append({"role": "assistant", "content": response.content})
    messages.append({"role": "user", "content": [{
        "type": "tool_result",
        "tool_use_id": tool_use.id,
        "content": json.dumps(result),
    }]})
    response = client.messages.create(
        model="claude-opus-5-6", max_tokens=1024, tools=tools,
        tool_choice={"type": "auto", "disable_parallel_tool_use": True},
        messages=messages,
    )
```

`run_tool` is the script's own function. This version handles one `tool_use` block per response.